**Reading a tool's enabled flag and permission policy (Anthropic Terraform provider)**

Whether an agent's `bash` or `edit` tool is enabled, and which permission policy applies to executing it, can both be read with the Anthropic Terraform provider, which is in public beta. The first value is a Boolean called `enabled`, and the second is a nested object called `permission_policy`. In the `anthropic_beta_agents` data source these read-only attributes belong to the `bash` and `edit` configs inside `items.tools.agent_toolset_20260401.configs`.

```text
items.tools.agent_toolset_20260401.configs.bash.enabled
items.tools.agent_toolset_20260401.configs.bash.permission_policy
items.tools.agent_toolset_20260401.configs.edit.enabled
items.tools.agent_toolset_20260401.configs.edit.permission_policy
```